# Who writes the workflow, and how the knowledge-wiki notebook checks it

In Anthropic's knowledge-wiki quickstart, found under `managed-agents/knowledge-wiki` in the claude-quickstarts repository, the wiki build is one Claude Managed Agents session running one dynamic workflow. A single message states the goal and names the agents, and the lead agent then writes the workflow.

By default the lead agent runs on `claude-sonnet-5-5`, a model it shares with the raw-documents baseline that the notebook uses for comparison. The agents that do the reading run on `claude-haiku-5-5` by default; these are the extractors, the resolver, the analyzers, the organizer and the analysts.

The build takes place inside one long notebook cell, "Run the build". As each phase and thread starts, the cell prints it. The setup skill for the quickstart (`skill.md`) directs Claude to suggest that the user start the cell and return to it later, not sit watching it.

Once the run is over, the notebook has a step called "Check what ran". There it asks the lead agent to print the workflow that it wrote, and it places that printout next to the platform's records. The two items have different standing. The reprinted workflow is the lead agent's own account of what it wrote. Where the account and the platform's records disagree, the records win.